Consider an attestation on the Security posture page that moves from attested as Failed to Completed. The Activity Feed of Anthropic's Compliance API would write the old value as `control_failed` and the new one as `completed`; the third possible value is `accepted_risk`, for Accepted risk. On the `org_security_control_attestation_updated` activity, the old value goes in `previous_status` and the new one in `status`. A cleared attestation has no `status`, and an activity whose `action` is `attested` has no `previous_status`.